Each tool type in Claude Managed Agents has its own executor. Prebuilt Claude Agent tools (`agent_toolset_20260401`) are run by Anthropic, with one exception: in `self_hosted` environments the developer's worker supplies and runs the file and bash tools. MCP tools (`mcp_toolset`), the capabilities exposed by connected MCP servers, are run by Anthropic's orchestration layer. Custom tools are run by the developer's application, which handles each call and returns the result.